Hands-on coding in a checkout on your own machine calls for a tool that sits in your terminal or IDE and uses the credentials and files already there. Of Claude Tag, Cowork and Claude Code, that tool is Claude Code. Its work is visible only to you, as with Cowork in claude.ai chat, and unlike Claude Tag, whose work everyone in a Slack channel can see.